An admin at a charity cleared a volunteer team's special rule on a Claude add-on. The developer's change-history screen, which watches each plugin's last-modified time, never noticed.

Removing an installation setting (the rule for who can use an organization-owned plugin) through the Plugins API leaves the plugin's `updated_at` alone. The removal is recorded on the Activity Feed, so a history screen should look there. Code that makes the call itself, `DELETE /v1/organizations/plugins/{plugin_id}/installation_settings/{target}` with `write:plugins`, can also save the response:

```json
{
  "type": "plugin_installation_setting_deleted",
  "plugin_id": "plugin_01Hq3vX8kZcN2mB7pR4tY9wL",
  "target": { "type": "rbac_group", "rbac_group_id": "rbac_group_01F3xQqQzXyWvUtSrQpOnMlK" }
}
```

This object has no `id`. The pair of `plugin_id` and `target` identifies what was removed, and for the organization-wide setting `target` is `{"type": "organization"}`. The Plugins API is limited to Claude Enterprise organizations.